**Getting an environment ID for your own infrastructure**

Before sessions can send tool calls to your hosts, Claude Managed Agents (beta) needs an environment for them to target. Clicking through the Claude Console produces one: on the Environments page choose **Create environment**, then set **Hosting** to **Self-hosted**. Code produces one too, and the response carries an `id`. In Python, the call is `client.beta.environments.create` with a `self_hosted` config:

```python
client = anthropic.Anthropic()

env = client.beta.environments.create(
    name="self-hosted",
    config={"type": "self_hosted"},
)
print(env.id)
```